**Same data, different readers**

One set of program results can support several stories, and the right one depends on the person to be persuaded. Personal stories and community impact move individual donors. Strategic insights and risk assessment are what a board member needs, whereas a foundation officer looks for cost-effectiveness and scalability. A nonprofit writing its impact report with Claude gets the emphasis right by naming the readers and their concerns in the prompt, a practice known as specifying the audience's priorities.